A bookkeeper who codes on weekends has written a small TypeScript tool that lets Claude read invoices from a folder on her laptop. Her colleagues want it too, but none of them has Node installed. What she needs is an MCPB bundle: a local MCP server packaged with its runtime as a single installable file.

The build-mcpb skill, part of the mcp-server-dev plugin in the anthropics/claude-plugins-official GitHub repository, gives a three-step Node pipeline. She installs dependencies, bundles the code into `server/index.js` with esbuild, and packs the result:

```bash
npm install
npx esbuild src/index.ts --bundle --platform=node --outfile=server/index.js
# or: copy node_modules wholesale if native deps resist bundling
npx @anthropic-ai/mcpb pack
```

If one of her packages has native dependencies that resist bundling, the skill's fallback is to copy `node_modules` wholesale instead of relying on esbuild.